Handling the memory tool's `create` command in the Claude API takes three steps in your code. First, check the `path` that Claude sent and make sure it points inside the memory folder. Second, write the `file_text` to the real file that the path matches. Third, send Claude a `tool_result` block, the reply to its tool request, with a short message such as "File created successfully at: /memories/rules.md". The path check comes before the write because a path can lead out of the memory folder to your other files.